Sometimes an owner has to enable a connector in claude.ai, which also approves the request, because the beta Approve Connector Request endpoint cannot. This happens when a Claude Enterprise organization has no Connector for the listing and one of three things is true, each reported as a `400`. The connector was enabled before and removed (`connector_previously_removed`). The organization must accept legal terms at every enablement (`legal_attestation_required`). Or enabling needs input that only claude.ai's settings take (`connector_requires_setup`, with the input named in `details.setup`).